### Code review: is `timeout=(5, 60)` a 60-second ceiling?

*A comment in our Python poller for Claude Managed Agents events claims the call "can never exceed a minute" because of `timeout=(5, 60)` in `requests`. I've believed that for years. True?*

The comment is wrong. That setting is a per-chunk read timeout: every byte that arrives resets it, so it puts no cap on the call's total duration. A response that trickles in slowly can block forever. Switching libraries doesn't help, since `httpx.Timeout(120)` works the same way.

For a hard wall-clock deadline, you have two options. Track `time.monotonic()` at the loop level and exit explicitly once the limit passes, or wrap the work in `asyncio.wait_for()`. The recommended path is to drop the hand-rolled HTTP and fetch events with the Anthropic SDK's `client.beta.sessions.events.list(session_id=session.id)`.